**Q: Frontend boxes in a Playground plugin code map are light blue, right?**

Yes. In the light-theme palette of the code-map template in Anthropic's Playground plugin, the Client/UI layer uses the node fill #dbeafe, labeled blue-100. That layer covers React components, hooks and pages. A node is the rounded rectangle that stands for one component on the diagram's SVG canvas, and it carries the fill in its `color` field, as in the template's own sample node:

```javascript
{ id: 'api-client', label: 'API Client', subtitle: 'src/api/client.ts',
  x: 100, y: 50, w: 140, h: 45, layer: 'client', color: '#dbeafe' }
```

Keep this pale fill separate from #3b82f6, the blue that the same template assigns to `data-flow` connection lines.